**Q: I never know how long to give bidders. Too short seems unfair and too long drags things out. Does Anthropic's process-letter skill suggest anything?**

A: It does. The process-letter skill says that deadlines should be "firm but reasonable" and gives typical lengths: 2-3 weeks for IOIs and 3-4 weeks for final bids. An IOI is an indication of interest, a buyer's first-round submission, while final bids are the binding offers submitted after diligence. The skill qualifies both ranges with the word "typically". In an initial process letter, the deadline appears under Submission Details with both a date and a time. The skill belongs to the Investment Banking plugin in the anthropics/financial-services repository on GitHub.